A network engineer has been asked to confirm that company servers will survive an upcoming Claude Desktop encryption change, but the company has hundreds of machines and she doesn't know which ones matter or where to test from.

For the change announced by "Claude may stop connecting to some older servers", in Claude for Government or Claude Desktop on third-party (3P), two groups need checking: the servers that the organization's plugins' command-line tools connect to, and the servers on its list of allowed hosts. That list is **Allowed network hosts** in Claude for Government and `allowedEgressHosts` on 3P. She runs the HTTPS and SSH checks from her users' network. Where the list has a wildcard entry, such as `*` or `*.example.com`, she checks the servers that users have Claude connect to. Servers should be ready by January 4, 2027.